Encryption keys and OpenTelemetry destinations are among the organization resources that appear in state for the Anthropic Terraform provider (beta). For an encryption key, state holds the key's identifier. For an OpenTelemetry destination, it holds the endpoint URL and the header names. State for organization resources contains no secrets, although the values that it does hold are in plain text and also show in plan output.